Each time a volunteer asks a food bank's scheduling assistant about open shifts, the app sends Claude the entire season's calendar and gets back a long, chatty rundown. The answers are correct but slow, and the developer wonders which half of the exchange is to blame.

Both halves count. On the Claude API, input tokens in the prompt must be processed and output tokens in the reply must be generated, and the fewer there are, the faster the response comes. The developer can send only the relevant week of the calendar and also ask Claude for a concise reply.

Trimming has a condition: tokens should come out only while performance stays high. A calendar cut so far that Claude misses an open shift is a poor trade. Prompt clarity, output quality and token count have to be balanced, and finding that balance might take some experimentation with several versions.